Judging by a stopwatch, Priyanka cannot tell whether her recipe assistant is really reusing its long instructions or whether some requests just happen to be fast. With prompt caching in the Claude API, the response's `usage` object answers the question directly.

The Claude Cookbook tutorial published August 14, 2024 monitors four fields using the Anthropic Python SDK and `claude-sonnet-4-5`. `usage.cache_read_input_tokens` counts tokens read from the cache, and `usage.cache_creation_input_tokens` counts tokens written to it. `usage.input_tokens` and `usage.output_tokens` cover regular input and output. The tutorial reads the two cache fields with `getattr` and a fallback value:

```python
input_tokens = response.usage.input_tokens
output_tokens = response.usage.output_tokens
input_tokens_cache_read = getattr(response.usage, "cache_read_input_tokens", "---")
input_tokens_cache_create = getattr(response.usage, "cache_creation_input_tokens", "---")
```

Here `response` comes from `client.messages.create`. Priyanka expects a cache write on the first call with `cache_control` and cache reads on the calls after it.